**Where do the skills in claude.ai actually come from? Does Anthropic write them all?**

Anthropic writes only some of them. Skills in the Claude apps have several origins:

- **Anthropic skills** are pre-built for creating Excel, Word, PowerPoint, and PDF documents.
- **Partner skills** come from Anthropic's partners and work with their MCP connectors.
- **Organization-provisioned skills** are deployed organization-wide by an Owner on a Team or Enterprise plan.
- **Custom skills** are ones you create for your own specialized workflows.

Origin matters for trust: skills you upload yourself and skills someone shares with you aren't reviewed by Anthropic, so read their `SKILL.md` and files before using them.